A training coordinator at a travel agency certifies agents in Spanish and Portuguese. After each course she wants her tracking tool to record the new ability on the agent, drop lapsed ones, and show what each agent handles and which waiting lines they serve.

In Zoom Contact Center's Users API, these are a user's skills and queues. The Zoom plugin for Claude, in Anthropic's knowledge-work-plugins repository, lists an OAuth scope (permission string) for each call in `granular-scopes.md`. Assigning a user's skills needs `contact_center:write:user_skill:admin`, and unassigning a skill needs `contact_center:delete:user_skill:admin`. Listing a user's skills needs `contact_center:read:list_user_skills:admin`. Listing a user's queues needs `contact_center:read:list_user_queues:admin`.

Each of the four calls has a different scope, so her developer requests all four. The spelling matters: the two change scopes use singular `user_skill`, while the list scope uses plural `list_user_skills`.